**Can I treat all 4xx refresh responses alike?**

*I'm porting Anthropic's Python token refresh for Linked billing and want one branch for client errors.*

You need two. In the sample for Claude Platform OAuth (beta), the tokens are saved with a hold, which blocks further sends, before the request. What the first response says decides whether the hold survives:

```python
if error_body(response).get("error") == "invalid_grant":
    save_tokens(connection_id, replace(held, hold_reason="invalid_grant"))
    raise hold_error(connection_id, "The refresh returned invalid_grant.")
if response.status_code != 200:
    save_tokens(connection_id, tokens)  # original tokens, hold removed
    response.raise_for_status()
```

With `invalid_grant` in the body, the hold stays and `hold_error()` supplies a `RefreshOnHoldError`. Other `4xx` responses such as `429`, and a `503` refusal (`retry-after` header plus top-level `"type": "error"`), keep the refresh token usable. Waiting and resending are left to the caller.